A plugin agent, according to the component schemas of Anthropic's create-cowork-plugin skill in anthropics/knowledge-work-plugins, is a Markdown file with YAML frontmatter stored at `agents/agent-name.md`. Four frontmatter fields are required: `name`, `description` (the triggering conditions, with `<example>` blocks), `model` and `color`. A fifth field, `tools`, is an optional array that restricts the agent to specific tools. The sample `code-reviewer` agent sets these values:

```markdown
model: inherit
color: blue
tools: ["Read", "Grep", "Glob"]
```